A platform owner at a consultancy wants to know whether her colleagues use the Atlassian connector mainly to look things up or to change things. Get Connector Usage (`GET /v1/organizations/analytics/connectors`) in the Claude API sorts connector tool calls into three buckets. It is available to Claude Enterprise organizations with an API key that has the `read:analytics` scope.

The `read_call_count` field covers calls whose trusted read-only annotation marked them read-only, and `write_call_count` covers calls whose trusted annotation marked them not read-only. Calls with no trusted read-only annotation go to `unclassified_call_count`. All three count calls, not distinct users, so one busy consultant can account for many of them. Every call recorded on a classified surface lands in exactly one bucket, and the three sum to the day's classified calls. The fields are null when the read/write split is not enabled for the organization or the day predates 2026-05-29.